A self-hosted Claude Managed Agents (beta) worker has cleanup to do on exit: uploading memory files that changed and stopping the work item in flight. With the Python SDK's `EnvironmentWorker`, it gets that chance when you cancel its asyncio task instead of killing the process. Route `SIGINT` and `SIGTERM` to the task with `loop.add_signal_handler(signum, task.cancel)`, then await it under `contextlib.suppress(asyncio.CancelledError)`.

```python
task = asyncio.create_task(worker.run())
loop = asyncio.get_running_loop()
for signum in (signal.SIGINT, signal.SIGTERM):
    loop.add_signal_handler(signum, task.cancel)
with contextlib.suppress(asyncio.CancelledError):
    await task
```